Row number 4182 is how a landscaping-quote tool identifies one of its customers, so the developer sends that number as `user_profile_id` when starting a billing link. The pushed authorization request to `auth.claude.com` comes back with `invalid_request`.

The parameter expects something else. In Claude Platform OAuth, a beta service, a user profile is a record in your own Claude organization (your company's account with Anthropic) that stands for one of your customers. It lives on your side, not in the customer's organization, and user profiles are handled through the Claude API at `https://api.anthropic.com`.

A `user_profile_id` that isn't an active user profile in your organization triggers `invalid_request`. The tool should store the profile's ID next to row 4182 and send that ID. Once linked, the customer's connection ties their Claude organization to that profile; a conflicting link returns `user_profile_already_linked`.